**How to prepare the old release's files on Kubernetes (self-hosted Claude Managed Agents)**

When you roll a self-hosted Claude Managed Agents deployment back to the release that it ran before an upgrade, the old server needs the files that it had at that time. It can't start with a setting that belongs to a later release. On Kubernetes, work through these steps.

1. **Look for extra work.** Read `CHANGELOG.md` in the new release's archive for anything additional that going back from each release requires. For every setting that you added since the upgrade, find its rollback steps in the documentation in that archive. Some settings, including TLS for the egress gateway, have to be undone while the new release still runs. Keep a record of each thing that you undo.
2. **Copy the new values files.** Repeating the upgrade overwrites the new release's values files, so save them elsewhere first.
3. **Place the old values files.** The old server values file and each old sandbox values file go in the top directory of the old release's archive.
4. **Repeat the memory limit.** Set any memory limit that your server has now in `server.resources.limits.memory`.
5. **Repeat the session size limits.** If you raised `limits.max_event_read_bytes` or `limits.max_model_request_bytes`, copy the value into the old files. Omit this step for 0.16.x or earlier, which doesn't start with either setting.

Steps 4 and 5 protect large sessions, because a session that has outgrown the old release's limits ends permanently at its next turn.

Check the cluster version as well if your sandboxes run on Google Kubernetes Engine (GKE). A return to 0.16.x or earlier is allowed only while the cluster is still on GKE 1.35, and that holds for both a redeploy and a restore from backup.